**Q: The Seats page in our Claude for Government tenant admin portal gives me nothing to hand out, and Readiness flags "Configure the seat pool". Does that mean nobody can get a seat until it's fixed?**

Not quite. The unfinished **Configure the seat pool** check means that none of your billing accounts has been given a seat pool, which leaves the **Seats** page without any seats on Anthropic-managed tiers for you to distribute. Anthropic sets up that pool, so contact your Anthropic representative about it. Meanwhile another route stays open: an organization that creates its own self-managed seat tiers can still assign its users seats on those tiers.